In 42% of organizations, no single owner was responsible for what AI cost or what outcomes it produced, and accountability was instead shared between IT and finance. Anthropic's September 14, 2026 article "Deploying AI from pilot to production" reports this number. The study behind it is Accenture's September 2026 Tokenomics research.